Square brackets reach the Usage and Cost Analytics API as written when cURL is run with the `-g` option. That matters for project tag reports on Claude Platform (beta header `analytics-usage-cost-2026-08-24`), where brackets appear in both grouping and filtering. The character after `tags` tells the two apart. Filtering to a value uses the form that begins `tags[`, as in `tags[claude_project][cost_code][]=CC-4410`. Getting a row per value uses a group-by value that begins `tags.`, as in `tags.claude_project[cost_code]`.